Users of a design tool's integration complain that connecting takes too long and that they get asked to sign in again unexpectedly. The engineer responsible runs a Model Context Protocol (MCP) server that requires OAuth. Anthropic's recommended approach, given in its April 22, 2026 article on building MCP integrations, is CIMD (Client ID Metadata Documents) for client registration, which the latest MCP spec supports. Anthropic says CIMD gives users a fast first-time auth flow and far fewer surprise re-auth prompts, which covers both complaints. The capability is supported in the MCP SDKs, Claude.ai and Claude Code, and Anthropic said it was being broadly adopted across the industry. The advice applies when a server requires OAuth, and it belongs to Anthropic's wider point that standardized auth makes MCP practical for cloud-hosted agents.